The International Rescue Committee (IRC) piloted a new approach to health data visualization in 2025, deploying Claude Enterprise to frontline health staff and measurement specialists. The team changed a single variable, visualization, and did not overhaul the data pipeline. Burkina Faso served as one of the pilots, and an in-kind license from Anthropic supported the work there.